**I wrote my own handler for streamed tool calls from the Claude API. Surely fine-grained tool streaming means learning a new set of event types?**

There are no new events to learn. Fine-grained tool streaming, enabled with `eager_input_streaming: true` on a user-defined tool, sends tool input unbuffered, but it uses the same streaming messages events as standard tool use. Your handler still receives `content_block_delta` events of type `input_json_delta`, each carrying a `partial_json` string, and those fragments join into the full tool input. Concatenate them and parse the result on `content_block_stop`.

What differs is the guarantee about the result. The server doesn't validate the fragments in this mode, so the joined string might not be valid JSON, and the parse needs a guard.